An undocumented log field can lead an AI agent to a wrong conclusion, just as it can mislead a new analyst, so Michael Moore of Anthropic advises writing down the meaning of every field. To the same end of analyzable security data, he recommends consistent identifiers for users, hosts and workloads, synchronized clocks, and events recorded in UTC. Where it is possible, his December 18, 2026 article also advises normalizing events to a common schema such as OCSF.